Newly given the admin role, a developer on a farm-irrigation advice app plans to manage the Claude Console organization from her terminal. A colleague set up her command-line tools long ago, and she can't tell whether they are current enough.

Signing in with the `org:admin` scope requires the latest version of the `ant` CLI. She prints her installed version:

```bash
ant --version
```

Then she compares it with the newest release at https://github.com/anthropics/anthropic-cli/releases. If hers is older, three methods install the latest version. The curl script covers macOS, Linux and WSL:

```bash
curl -fsSL https://platform.claude.com/install/ant.sh | sh
```

Homebrew covers macOS with `brew install anthropics/tap/ant`. Building from source uses `go install github.com/anthropics/anthropic-cli/v2/cmd/ant@latest` and needs Go 1.26.11 or later. Once the versions match, she can run `ant auth login --profile admin --admin`.